**Is there an Anthropic organization behind the project?**

A new Anthropic organization for a Google Cloud project is a feature of only one of the two Claude offerings there, Claude Models on Google Cloud (Anthropic managed). A project that uses Claude with no Anthropic organization, and that has the Agent Platform API (`aiplatform.googleapis.com`) enabled for the purpose, is set up for Claude Models on Google Cloud (Google managed).